`mongodb-schema-design` is a skill in the MongoDB (Self-Managed MCP) plugin from the Claude marketplace. It covers MongoDB schema design patterns and anti-patterns. Its description lists four occasions for using it: designing data models, reviewing schemas, migrating from SQL, and troubleshooting performance issues that are caused by schema problems.